Someone on a fitness-class scheduling team writes a rule that adds a long prefix to the model name whenever the deployment runs "on Amazon." The rule is too broad for Claude Sonnet 4.6, because two Amazon-related platforms offer it and they name it differently.

Only Amazon Bedrock uses a special ID. There, Claude Sonnet 4.6 sits on the `bedrock-runtime` endpoint, is reached through the InvokeModel and Converse APIs, and goes by `global.anthropic.claude-sonnet-4-6`. Claude Platform on AWS uses the plain ID, as do the Claude API, Microsoft Foundry and both Claude Models on Google Cloud offerings (Google managed and Anthropic managed). In Python, the rule should test for Bedrock alone:

```python
def sonnet_4_6_model_id(on_bedrock: bool) -> str:
    if on_bedrock:
        return "global.anthropic.claude-sonnet-4-6"
    return "claude-sonnet-4-6"
```